**A thread linked to someone's laptop is blocking my Compliance API project delete with a 409. Who can unblock it, and how?**

The owner can. For a project in the new projects experience, a thread connected to the owner's computer makes `DELETE /v1/compliance/apps/projects/{project_id}` fail with "has sessions attached to it that this API cannot delete". Ask the owner to take any one of these actions:

* Disconnect the computer from the thread in Claude.
* Resolve the thread.
* Delete the thread.

After that, send your delete again. As an alternative that works in most cases, the owner can delete the project in Claude, though that route can also leave some sessions behind. Should both approaches fail, contact your Anthropic representative and include the `request-id` response header.